Under adaptive thinking in the Claude API, thinking is not guaranteed on each call. Thinking is the work Claude does before answering, and with the `adaptive` thinking type Claude determines whether to do it one request at a time. Within a single conversation, then, some turns can include thinking while others have none. Code that processes responses should be ready for both kinds of turn.